**Q: Reducing Claude API spend: what order?**

The Claude Cookbook guide "Cost Optimization on the Claude API" gives seven steps in this order:

1. **Preparation before optimizing:** get it working on a capable model, build an eval, measure a baseline.
2. **Prompt caching:** reuse tokens on later turns instead of reprocessing them.
3. **Input token management:** let the model discover context via tools.
4. **Agent-loop efficiency:** keep multi-turn context from compounding.
5. **Output token management:** set tighter generation constraints.
6. **Batch API:** defer non-interactive workloads to an async queue.
7. **Model selection and effort:** find the cheapest tier that still clears your quality bar.

Model selection sits at the end because it directly constrains your product's intelligence, even though it is the easiest lever to pull.